The Zoom SDK requires a class that implements one of its C++ interfaces to implement every pure virtual method, meaning every method declared with `= 0`. That is the position of the Windows Meeting SDK guide in the partner-built Zoom plugin from Anthropic's knowledge-work-plugins repository. Platform-specific methods count too. Leaving out even one method produces abstract class errors when the code is compiled.